**How do I pick tool calls and text out of a `BetaMessage`?**

*First week with the Anthropic Java SDK. The response seems to be a list of mixed pieces.*

Those pieces are content blocks, and `response.content()` gives you all of them. Stream the blocks and use `flatMap` to keep one kind. Calling `toolUse().stream()` on each block leaves the tool calls, and `text().stream()` leaves the text blocks, whose string you read with `textBlock.text()`.

```java
// Tool calls
response.content().stream()
    .flatMap(contentBlock -> contentBlock.toolUse().stream())
    .forEach(toolUseBlock -> IO.println(toolUseBlock.name()));

// Final text
response.content().stream()
    .flatMap(contentBlock -> contentBlock.text().stream())
    .forEach(textBlock -> IO.println(textBlock.text()));
```

`response` is the `BetaMessage` returned by the beta call `client.beta().messages().create(...)`. The snippet follows JDK 25 style, so on earlier versions replace `IO.println` with `System.out.println`.